A library consortium's sync job matches its branch-network spreadsheet, string by string, against what Claude has stored. It never sees a match, so it rewrites the list on every run.

The cause is normalization. The IP allowlist Admin API (beta, header `admin-ip-allowlist-2026-10-22`) stores each range in a standard form: `203.0.113.5/24` becomes `203.0.113.0/24`, a bare `203.0.113.5` becomes `203.0.113.5/32`, and `2001:DB8:0:0::/48` becomes `2001:db8::/48`. The spreadsheet should hold those forms before any comparison.

The version helps too. `ip_ranges_version` depends only on the ranges, so identical lists share a version whether the allowlist is on or off. With the Python SDK, the job can check whether the stored list differs from the last one it saved:

```python
client = anthropic.Anthropic()

allowlist = client.beta.organization.ip_allowlist.retrieve()

# last_saved_version: kept from the previous write's response
unchanged = allowlist.ip_ranges_version == last_saved_version
```

Toggling the allowlist in settings won't alter that value.